**Four changes an activity poll may never show you**

A status change, a deletion, a tag edit, and activity whose time was recorded late or not at all: polling the Claude Compliance API for recently active remote sessions (Claude Enterprise) won't report the first two and can miss the other two. The last case is rare and silent, with no error returned, though the session's transcript can still be fetched regardless of the recorded time. Schedule a full default-order listing now and then in addition to the poll. The poll sorts and filters on `updated_at`, which reflects a session's latest transcript activity.